**Q: Does the version string I pick for Claude's web search tool change how data retention eligibility works, or is it purely a feature choice?**

It changes eligibility. The `web_search` tool on `/v1/messages` is eligible for zero data retention (ZDR), with restrictions for Covered Models, and for HIPAA readiness. However, `web_search_20260209` and later versions, including `web_search_20260318`, are not eligible for Legacy ZDR, EFS ZDR or HIPAA readiness by default. The reason is dynamic filtering, in which Claude writes and runs code that filters search results before they reach the context window.

To turn dynamic filtering off, set this property on the web search tool:

```json
"allowed_callers": ["direct"]
```

The basic version, `web_search_20250305`, has no dynamic filtering.